For the winter season, a ski resort's app adjusts its itinerary agent at session start, without editing the saved agent. The lead agent follows the adjusted configuration and so do the copies it makes of itself, yet the lift-status helper behaves exactly as before. The developer suspects a bug.

This is how Claude Managed Agents (beta) is designed. Creating a session with `agent_with_overrides` overrides an agent's configuration for that session, and in a multiagent session the overrides apply to the coordinator (the delegating agent) and to its `{type: "self"}` copies. Roster agents referenced by ID always use their own as-created configuration, and overrides never propagate to them.

```python
"predefined_agents": [
    {"type": "self"},   # receives the session's overrides
    lift_status.id,     # keeps its own configuration
]
```

Work that depends on the per-session changes can go to a `self` copy. Anything seasonal that the lift-status helper must know can travel in the task the coordinator sends it.